**Client View and Component View: How Their Problems Differ**

The Zoom Meeting SDK for web can be used in Client View or in Component View, and the Meeting SDK troubleshooting guide in the partner-built Zoom plugin for Claude assigns some problems mainly to one or the other.

**Loading the SDK.** The Component View API uses `ZoomMtgEmbedded`. The CDN provides `ZoomMtg`, so calling the Component View API from a CDN load produces `ZoomMtgEmbedded is undefined`. The fix is to use npm for `ZoomMtgEmbedded`.

**A blank or black area after joining.** In both modes the Zoom UI can be rendered yet hidden behind a single-page app's layout, modals or fixed headers. This is mostly a Client View problem, solved by giving `#zmmtg-root` the declarations `position: fixed`, `top`, `left`, `right` and `bottom` of 0, `width: 100vw`, `height: 100vh` and `z-index: 9999`, each with `!important`. Component View shows it only occasionally, when its container is mis-sized or overlaid, and a Component View container set to `display:none` or `height: 0` is a further cause. Denied camera permission, no video started and global CSS resets are also listed when the black screen persists.

**A cropped toolbar.** When the Zoom UI exceeds the viewport in Client View, the toolbar can fall off screen. The fix uses the same fixed, full-viewport placement on `#zmmtg-root` and adds `transform: scale(0.95) !important` with `transform-origin: top center !important`.

**Customizing the interface.** For requests to hide the passcode or invite URL, or to remove built-in controls, the guide starts by confirming which of the two views is in use. It prefers supported options, such as `customize.meetingInfo` in Component View, and advises avoiding brittle CSS hacks unless no supported alternative exists.